If your SMTP server listens on more than one port, pick one that offers STARTTLS, because a self-hosted Claude Managed Agents server has no other way to connect when it sends risk detection alerts. Avoid `465`, since configuring that number keeps the server from starting at all. With no port configured, the server uses `587` and must reach the SMTP server directly there. To use a different port, set `mail.port`, whose environment variable is `CMA_MAIL__PORT`.